**List Events (Amazon Bedrock)**

List Events is the beta endpoint that reads back the events of a Managed Agents session on Amazon Bedrock. It is a GET request with one path parameter, `session_id`, the ID of the session whose events you want:

```
GET /anthropic/v1/sessions/{session_id}/events
```

The response holds a `data` array of that session's events, ordered by each event's `processed_at` timestamp.